Verified review is the second level of review for MCP connectors in the Claude directory, beyond the default Community approval. Anthropic may move a listing into Verified review when the listing is flagged as highly useful to Claude users. The escalation is assessed automatically. It is also not guaranteed: Anthropic may escalate a flagged listing, and a submitted server is approved as a Community connector by default.